**Questions about tracing MCP tool calls with Claude Platform**

*Which products support this?* OpenTelemetry API tracing covers every model on the Messages API and Managed Agents, whether you use the Claude API, Claude Platform on AWS, or Claude Models on Google Cloud (Anthropic managed). Trace context reaches MCP (Model Context Protocol) servers attached through the Messages API's MCP connector or the Managed Agents MCP connector.

*Where does my server find the parent span?* Look in `params._meta` of requests such as `tools/call` for a W3C `traceparent`, the standard value that identifies a trace and a parent span. In `tools/call`, it points to the MCP client span. Use it, and your server's spans sit beneath the API's.

*Will it always be present?* The API includes it when your request had a `traceparent` header, or when a destination (an OTLP endpoint set up to receive API spans) gets the request's spans.

*What if my client turns sampling off?* Your MCP server still gets the `traceparent`. The API preserves the off state of the sampled flag, which lets the server work out whether to record spans.

*Do both APIs have the same zero data retention status?* They don't. API tracing is eligible for zero data retention (ZDR), subject to restrictions for Covered Models, and spans follow the eligibility of the feature behind them. `/v1/messages` is the applicable endpoint, while Claude Managed Agents is not ZDR eligible.